**Q: I'm new to MCP and building a shopping server. Without sessions, how does the server know which cart an item belongs to?**

The server gives each cart an ID, and every later call names it. This is the state-handle pattern from SEP-2567, a Model Context Protocol (MCP) proposal created on 2026-03-11. A state handle is an identifier that the server mints and the model passes along. Rather than scoping the cart to a session, expose tools shaped like this:

```
create_basket()            -> returns basket_id
add_item(basket_id, ...)
```

The model calls `create_basket()`, receives a `basket_id`, and includes it in subsequent tool calls such as `add_item(basket_id, ...)`. SEP-2567 records the design as accepted, so confirm protocol requirements in the current MCP specification.